**Audience of the `deniedModels` changelog entry**

Anthropic's changelog entry on `deniedModels`, titled "Admins can block specific models in Claude Code", is filed under the department "IT and admins". It lists three account types: Team, Enterprise and API. The `deniedModels` setting that it announces is a Claude Code managed setting that blocks specific models, even ones that the `availableModels` list allows.